**Matching exact names, IDs and codes that embeddings blur**

Embedding-based retrieval blurs literal strings such as names, IDs and codes. To catch them, the Claude Cookbook's MongoDB Atlas example for Claude Managed Agents adds keyword and phrase matching over text fields, ranked with BM25. MongoDB provides this through the `$search` stage. In the Python notebook, `LEXICAL_PATHS` holds the searchable fields, `_project_stage()` selects the returned fields, and the function that assembles the pipeline is `build_lexical_pipeline`.

```python
def build_lexical_pipeline(query, *, limit, search_index=SEARCH_INDEX_NAME) -> list[dict]:
    return [
        {"$search": {"index": search_index, "text": {"query": query, "path": LEXICAL_PATHS}}},
        {"$limit": limit},
        _project_stage(),
    ]
```